Priya maintains a Rust command-line tool with a hand-typed list of model names, and the list keeps going stale. The rest of her code already goes through the beta part of the Anthropic Rust SDK, so she wants model lookups from the same place.

The resource she needs is `client.beta().models()`, which has exactly two methods. To fill her picker, she calls `list(ModelListParams)`. It sends `GET /v1/models`, and awaiting it gives a `Page<BetaModelInfo>`, a page of model records. When a user types one specific model ID, she calls `retrieve(ModelRetrieveParams)` instead. That method sends `GET /v1/models/{model_id}` and returns a single `BetaModelInfo` when awaited. Both methods sit under the beta namespace, so her function signatures should name `BetaModelInfo`, with the `Beta` prefix.